A cost of $412.80 USD arrives from the Claude Enterprise Analytics API as `"41280.000000"`. Reading that figure as dollars overstates the spend a hundredfold, because the unit is cents. It is also a string, so it needs parsing before any arithmetic. Use decimal parsing, and stay away from binary floating point for sums that could go beyond several million dollars. A Python example:

```python
from decimal import Decimal

cents = Decimal("41280.000000")
usd = cents / 100
```

The API's currency amount fields follow this format of decimal strings in cents.